Finding the places where AI adds the most value, while holding risk to patient safety and compliance low, is the aim when a life sciences organization selects its first AI pilots. Those pilots should serve the organization's scientific priorities as well as its business objectives. Anthropic frames pilot selection this way in the part of its Enterprise AI Transformation Guide for Life Sciences devoted to choosing pilot projects.